**Q: We already build a lot on the ServiceNow platform. Am I correct that with the Claude connector we aren't limited to whatever ServiceNow ships, and can make our own MCP servers?**

Yes. The ServiceNow listing in the Claude marketplace describes two options. The first is to use out-of-the-box, domain-specific MCP Servers, which are built by ServiceNow App teams. The second is to build your own custom ServiceNow MCP Servers, using the ServiceNow platform capabilities your teams use today. A team that has already invested in ServiceNow platform work can draw on those same capabilities for a custom server, while the ready-made servers from ServiceNow App teams each cover a particular domain.